A team assessing a drug target may want to know which drugs already hit it, what action type and phase each has, and what safety liabilities they carry, including adverse effects and interactions. DrugBank's Claude marketplace listing calls this target diligence and says users can see every drug that hits the target. The tool for doing it in Claude is the DrugBank plugin.